**My script creates Managed Agents sessions, and one input has to sit several levels deep, at `reports/q3/totals.json`. Those folders don't exist in a fresh sandbox, so will the mount fail?**

Missing folders aren't a problem. When you mount a file at a nested `mount_path`, Claude Managed Agents (beta) creates the parent directories automatically. In the Python SDK, the `resources` list that you pass at session creation only needs the final location:

```python
resources = [
    {"type": "file", "file_id": "file_def456", "mount_path": "/reports/q3/totals.json"},
]
```

Both `reports` and `q3` are made for you. Every mount path is rooted under the session's uploads directory, so the agent finds the file at `/mnt/session/uploads/reports/q3/totals.json`.